Adaptive thinking on Claude Opus 4.8, enabled with `thinking: {type: "adaptive"}`, has triggering behavior that prompts can steer. Large or complex system prompts can make the model think more often than you want. Guidance like the following steers it, and you should measure how the change affects performance:

```text
Thinking adds latency and should only be used when it will meaningfully improve answer quality — typically for problems that require multistep reasoning. When in doubt, respond directly.
```